**We have people asking for bigger budgets, and I'd like to pull those asks through the Claude API. I believe the list comes back with the newest ones on top. Is that so, and how do I look at just one?**

Yes, the newest come first. In the Claude API's beta Spend Limits API these asks are called spend limit increase requests, and they have their own path, separate from `spend_limits`. The list endpoint returns them most recent first, and adding a request's ID to the path retrieves that single request.

```
GET /v1/organizations/spend_limit_increase_requests
GET /v1/organizations/spend_limit_increase_requests/{spend_limit_increase_request_id}
```